A product manager for an online language club is writing the spec for a Mac video room. The parts about entering and exiting are done, and he needs to state what the app is responsible for while people are talking.

The Zoom plugin, a partner-built Claude plugin in Anthropic's knowledge-work-plugins repository, describes that middle stretch in its macOS Lifecycle Workflow for the Zoom Video SDK. Step five of the operational sequence reads: "Handle remote participant/media updates and view lifecycle." During a session, then, the app deals with updates about remote participants, updates about their media, and the lifecycle of its views.

The workflow's flowchart labels this stage "Process participant and media events." It follows the start of camera, microphone and share, and it comes directly before leaving the session. The spec can list those three duties under the in-call section.